A tunnel, a registered CA, a server certificate and the tunnel token all come out of one command when you work with MCP tunnels on Claude Platform, which are in research preview. The command generates the CA and the server certificate itself, handles CA registration and token retrieval, and saves the results to the destination you configured. It can attach to a tunnel that already exists, and it can create one when no tunnel ID is supplied. This command is `setup init`, a subcommand of the `setup` binary shipped in the `mcp-proxy` image.